**Design note: the two version numbers behind a Rust integration with Claude**

A service built on the Anthropic Rust SDK (the `anthropic` crate) depends on two separate versions, and our upgrade planning keeps them apart.

*The crate version.* The SDK follows semantic versioning (SemVer), a scheme in which the version number signals compatibility, and it uses Cargo's definition of that scheme, described at https://doc.rust-lang.org/cargo/reference/semver.html. The SDK is in beta, and a minor release before version 1.0 can contain breaking changes. We therefore treat a pre-1.0 minor bump as a change to review and test.

*The API version.* Each request to the Claude API is made under an API version, written as a date. The SDK release covered by this note sends `2026-10-21`. That value is tied to this release of the crate, so we record it next to the crate version.

*A number that is neither.* One Cargo feature, meaning an optional part of the crate, has digits in its name: `opentelemetry-0_33`. It is the switch that adds OpenTelemetry spans. With it enabled, the SDK emits a span for every request to the tracer provider that our application registers. The full name has to be typed exactly:

```bash
cargo add anthropic --features opentelemetry-0_33
```

Setup for those spans is shown under `telemetry` in the crate's reference at https://docs.rs/anthropic.